A demographer evaluating software for her research team wants to see the retrieval tools behind the IHME GBD connector for Claude, which pulls results from the Global Burden of Disease database of the Institute for Health Metrics and Evaluation. The connector's marketplace page lists sixteen tools whose names begin with `get`:

```
get_actual_vs_expected
get_cause_burden
get_cause_trend
get_child_mortality_trend
get_etiology
get_fertility
get_hale
get_impairment
get_injury_burden
get_le_decomposition
get_life_expectancy
get_mmr
get_mortality_probability
get_multi_location_trend
get_percent_change
get_population
```

Several names match her team's topics: `get_fertility`, `get_population`, `get_life_expectancy`, `get_child_mortality_trend` and `get_hale`, where HALE stands for healthy life expectancy. Three of the names end in `trend`. Her team would reach this data by asking Claude in plain language, and the connector retrieves existing results without modeling new values.